Marta leads a mobile team and approves the same harmless lookups in Claude Code dozens of times a day. She started a text file of commands she would like to allow permanently, but she forgets to update it and has no sense of which entries matter most.

The `/less-permission-prompts` skill, added in Claude Code 2.1.111 on April 16, 2026, was built for that chore. It scanned transcripts for common read-only calls to the Bash tool and to MCP tools, then proposed a prioritized allowlist for `.claude/settings.json`. An allowlist is the set of calls that are permitted in advance. Marta would run it as a slash command:

```
/less-permission-prompts
```

The scan looked for read-only calls, and its result was a proposed list drawn from the calls that appeared often in her transcripts.